**An onboarding conversation about tunnel credentials (Claude Enterprise MCP tunnels)**

*A new operator is taking over an MCP tunnel in Claude Enterprise. Two clusters serve it, and each has its own install, meaning its own copy of the tunnel stack.*

**New operator:** Both clusters belong to the same tunnel. Wouldn't one connect token for both be easier to track?

**Lead:** Think about the day we revoke it. With a token for each install, an Owner can revoke the token of one cluster and the other cluster stays connected. That's the reason the best practice is one connect token per cluster or host.

**New operator:** And if two installs did share a token?

**Lead:** Removing one of them takes an extra step. We'd have to keep the shared token through the whole removal, then replace the connect token on the install that remains.

**New operator:** Then I assume the certificate authority, the CA, follows the same rule: one per cluster.

**Lead:** It goes the other way. A tunnel has space for two CAs and no more, and replacing a CA needs some of that space to be free. So the recommendation for several clusters is to use our own CA and share it between them.

**New operator:** Separate tokens, but a common CA?

**Lead:** Yes, because each choice protects something different. Individual connect tokens confine a revocation to one install. A shared CA of our own keeps a replacement possible under the two-CA limit.

**New operator:** Does sharing the CA carry a risk?

**Lead:** Revoking it does. Requests fail immediately on any install still using a revoked CA, until an Owner adds it again or we replace it. When one cluster is retired, the CA stays as long as a remaining install uses it.